Supplying your own SSL socket factory, trust manager and hostname verifier is possible in the Anthropic Java SDK, but it comes at a potential cost. Special optimizations built into the system defaults may disappear once the implementations are changed, which is why the defaults are the recommended choice for most applications. An application that does need its own versions passes them while building the client, using `sslSocketFactory`, `trustManager` and `hostnameVerifier`:

```java
AnthropicClient client = AnthropicOkHttpClient.builder().fromEnv()
    .sslSocketFactory(yourSSLSocketFactory)
    .trustManager(yourTrustManager)
    .hostnameVerifier(yourHostnameVerifier)
    .build();
```